Opus executors on the Claude API's advisor tool (beta) typically call the advisor at an appropriate rate without additional prompting. An executor is the model that carries out the task and consults a higher-intelligence advisor model mid-generation for a plan or course correction. Anthropic states this behavior for Opus executors as a group, and Opus versions supported by the tool include `claude-opus-4-6` and `claude-opus-5-6`.